**The `-diagnostics.json` file in a bug report**

`<session-id>-diagnostics.json` is one of two files written by Claude Code's `/heapdump` memory command. It carries the statistics behind the summary printed in the conversation, with no conversation content or credentials. To report a memory problem, open a GitHub issue at https://github.com/anthropics/claude-code/issues and attach only this file. Leave out the `.heapsnapshot` file, which should not be shared.